# Textbook section: trading speed against quality in Claude applications

Latency is the time a Claude model spends processing a prompt and generating an output. Among the factors that can affect it are the size of the model, the complexity of the prompt, and the underlying infrastructure supporting the model and the point of interaction. Developers on the Claude API act on it through three strategies: model choice, prompt and output length, and streaming.

**Quality comes first in the sequence.** Consider a developer building a tool that explains compiler errors. The better path is to engineer a prompt that works well free of model or prompt constraints, and to apply latency strategies afterward. A developer who optimizes prematurely might never find out what top performance looks like.

**Model choice depends on the use case.** Anthropic offers a range of models with different capabilities and performance characteristics, which makes picking the appropriate one among the most direct ways to lower latency. The developer lists what the tool specifically requires in speed and in output quality, then selects the model that best fits.

**Shortening a prompt has a limit.** Redundant information and unnecessary details can go, but the intent must remain clear. Claude lacks context on the developer's use case, so unclear instructions might not lead to the intended inferences. If the error explainer serves beginners, the sentence saying so stays in the prompt.

**Streaming works on perception.** With streaming, the model starts sending back its response before the complete output exists. Users watch the explanation appear in real time, which can significantly improve perceived responsiveness. The application is free to process output as it arrives, update its interface, or carry out other tasks in parallel.